**The Claude usage report shows models my service never calls, and way more tokens than I expected. Is it broken?**

Probably not. Usage and Cost Analytics API reports cover your whole organization, including Claude Code and Console use. An API key shared across projects also blends their traffic, which makes per-project reads unattributable, including any read meant to confirm savings after a change ships. Always compare the measured footprint with your project's code: the models should match and the order of magnitude should be believable. Yours fails that check, so reconcile it against an estimate from the code and narrow the reads by product, key or workspace where you can. Direct optimization effort at your project's spend and not at the organization blend.